**Using Claude and your email to find people who can judge your work**

Before relying on a piece of work, you can have Claude propose 2–4 reviewers, each with a one-line reason and a brief note you could send. Getting there takes earlier steps, done one at a time: confirming the email connection, collecting the work, stating what expertise it requires, and searching your email for matching people. You do the outreach yourself, because Claude is told to contact no one, invent no names, and keep quotes from your emails out of the notes. Claude Academy calls this prompt a "phone a friend" check.